**Two memories, one file slot on a Mac**

If a memory store contains both `Plans/q1.md` and `plans/q1.md`, a Claude Managed Agents self-hosted worker (beta) running on a default macOS volume hits a collision. The paths differ in nothing but capitalization, and macOS volumes ignore that difference unless set up otherwise. To keep paths like these distinct when stores are downloaded into your sandbox, follow Anthropic's recommendation and give the worker a case-sensitive filesystem.